**Does a passed `expires` time mean my `ant` sign-in is dead?**

*So `ant auth status` shows an `expires` time from this morning, and my Ruby calls to Claude now get 401s. I figure the login is toast and I should generate an API key instead, right?*

No, the sign-in is still good, so don't switch to a key. The 401 comes from a limit in the `anthropic` Ruby gem: through at least version 2.22.0, it reads a sign-in made with `ant auth login` but never renews it. Once the `expires` time passes, its requests fail.

Renew the sign-in from the command line:

```bash
ant models list
```

Then rerun your script. If you are working inside Claude Code, type `! ant models list` at the prompt yourself, because Claude Code's own run can't save the new token when the Bash sandbox is on.